**Q: My pipeline only needs a rough label for each screenshot. Should I shrink images before sending them to Claude Opus 5.6? I never bothered on Claude Opus 4.5.**

Yes, downsample them if the extra detail isn't useful to you. High-resolution support is automatic on Claude Opus 5.6, and a full-resolution image can use about three times as many tokens as on Claude Opus 4.6, 4.5 or 4.1.

The difference comes from higher limits. The cap rises from 1,568 to 4,784 visual tokens, and the long edge from 1,568 to 2,576 pixels. Keep full resolution for the tasks that need fine detail, and reduce the images for jobs like your coarse labeling.